"We lose the mid-task reasoning if we drop the fixed allowance," argued the lead on a grant-research agent. The team had moved to a Claude model that answered their old requests with a 400 error.

The error comes from thinking type `"enabled"`, which turns on extended thinking with `budget_tokens`. Models that don't support this deprecated mode return a 400 error for it. The lead's worry doesn't hold: on those models, adaptive thinking interleaves, meaning Claude thinks between tool calls, with no beta. The `interleaved-thinking-2025-05-14` beta has no effect there.

So the team switches to adaptive thinking and removes the budget. The old rule still matters for any worker left on extended thinking, such as one on Claude Opus 4.5, which thinks between tool calls only when that beta is sent.